**Q: Two of our designs are nearly tied, and to make it worse, different people scored on different scales. How does the Claude for Manufacturing trade study skill deal with that?**

The trade-study-report skill lists both situations among its edge cases. When two options are within noise of each other, it says so explicitly rather than presenting a false winner. When scores sit on inconsistent scales, such as 1–5 against 1–10 against raw units, it normalizes them and shows the normalization, so the conversion is visible to the reader. Normalization is covered in the skill's reference file `reference/matrix-and-scoring.md`, which applies to Steps 1 to 3.